A grant writer at a nonprofit wants an AI system that drafts a proposal, checks the draft against the funder's criteria, and revises until it is ready. Anthropic's article "Common workflow patterns for AI agents—and when to use them" (March 5, 2026) calls this arrangement an evaluator-optimizer workflow. It pairs two agents in an iterative cycle. One agent generates the content, a second agent evaluates it against specific criteria, and the generator then refines its work based on that feedback. The loop repeats until one of two things happens: the output meets the quality threshold, or the cycle hits a maximum iteration count. For the grant writer, the generator would draft, the evaluator would compare each version with the funder's criteria, and the process would end at the threshold or the cap.